No external servers and no tokens are involved when Claude Code is connected to iMessage in the fully local way that one marketplace plugin offers. Reading is done straight from chat.db, the file that sits locally on the Mac, and outgoing replies are handled by AppleScript. The plugin built this way is called iMessage, a channel for Claude Code on macOS that appears in the Claude plugin marketplace.